An operations lead named Fatima wants a Rust dashboard for the jobs that her self-hosted workers take from an environment. It should show queue figures at the top, the jobs below, and a detail view where one job can be edited.

The beta resource `client.beta().environments().work()` in the Anthropic Rust SDK covers each part. For the figures, `stats(WorkStatsParams)` sends `GET /v1/environments/{environment_id}/work/stats` and returns `BetaSelfHostedWorkQueueStats`. For the table, `list(WorkListParams)` sends `GET /v1/environments/{environment_id}/work` and returns `Page<BetaSelfHostedWork>`, a page of self-hosted work items. The detail view uses one path, `/v1/environments/{environment_id}/work/{work_id}`, in two ways: `retrieve(WorkRetrieveParams)` sends a `GET` and `update(WorkUpdateParams)` sends a `POST`. Each of those two returns a `BetaSelfHostedWork` when awaited.